A developer wiring an agent into a library-catalog system is writing the Rust loop that reads the run's events. She searches the crate for functions named `approve` and `run_custom_tool` and finds nothing to import.

In a Claude Managed Agents (beta) event-streaming loop over SSE, those two functions are hers to write. `approve` decides whether a paused tool call may proceed, and `run_custom_tool` executes a tool that her application implements. Each receives the tool's name and its input as a `serde_json::Value`, so the project needs `cargo add serde_json`.

```rust
fn approve(name: &str, input: &serde_json::Value) -> bool {
    false // ask a person or apply your own rule
}

fn run_custom_tool(name: &str, input: &serde_json::Value) -> String {
    todo!() // your tool's implementation
}
```

The loop sends the approval decision back through `BetaManagedAgentsEventParams::user_tool_confirmation` and the tool's output through `BetaManagedAgentsEventParams::user_custom_tool_result`.